"Only list what actually applies" is the instruction that Anthropic's AI Governance plugin attaches to its record of a company's regulations, whether those are the EU AI Act, Colorado, BIPA, sector-specific rules or contractual requirements only. Two neighboring fields note any open regulatory matters and any external commitments, such as voluntary commitments, public AI principles or transparency reports. The instruction belongs to the "Regulatory footprint" field, under Company profile in the practice profile template that the `ai-governance-legal` cold-start interview fills in.